**Where the AWS region goes when creating a session**

To start a Claude Managed Agents session (beta) through Claude Platform on AWS, the region has to appear in the server name of the request. In the curl example it comes from the shell variable `$AWS_REGION`, which fills the middle part of the host, and the example's JSON body holds no region field. Putting the host and the Create Session path together gives the address for the POST request:

```
https://aws-external-anthropic.$AWS_REGION.api.aws/v1/sessions
```